The 3.5-character estimate says that one token, the smallest individual unit of a language model, represents approximately 3.5 English characters. Its scope is limited to English text on Claude models that predate the newer tokenizer. Claude 4.7 and later models and Claude Mythos Preview fall outside it, because their tokenizer splits the same text into approximately 30 percent more tokens. Exact figures for any model come from token counting with that model.